# Decision Guide: Should This Pull Request Go Through `/code-review`?

The `/code-review` command belongs to Anthropic's Code Review Plugin, which reviews pull requests (PRs) with several agents and scores each finding for confidence. These questions follow the advice in the plugin's README.

**Is the PR closed, a draft, trivial or already reviewed?** Running the command serves no purpose in these cases. It checks first and automatically skips such PRs, including trivial automated ones.

**Is it an urgent hotfix that requires immediate merge?** The README advises against using the command. Unlike the other cases on its "when not to use" list, this one is not marked as automatically skipped.

**Does the PR contain meaningful changes?** The command should be run. The README recommends it for all non-trivial pull requests, and it names three further cases: PRs touching critical code paths, PRs from multiple contributors, and PRs where guideline compliance matters.

**Is the PR very large?** A slow review is normal for large changes, the README says, with 4 independent agents running in parallel to ensure thoroughness. Its suggestion is to consider splitting a large PR into smaller ones.

**What happens once the review has run?** The command skips its output when it finds no high-confidence issues. When it does report issues, the README advises trusting the 80+ confidence threshold while treating the agents' findings as a starting point for human review. It also recommends keeping the repository's CLAUDE.md guideline files clear for better compliance checking, and updating them when the same review patterns recur.